The Read and Write Apple Notes extension, which connects Claude to the macOS Notes app, provides four tools according to its Claude marketplace listing:

- `list_notes`
- `get_note_content`
- `add_note`
- `update_note_content`

These names line up with the abilities that the listing describes for the extension, which are listing, reading, creating and updating notes.